**Building a bug-fixing agent as a first project**

An agent that locates the bugs in a sample file and repairs them is the first thing many newcomers can build with the Claude Agent SDK. Both TypeScript and Python developers can build it, and the instructions cover setup as well as the agent itself, which suits someone who has not used the SDK before. The guide that produces this agent is the Agent SDK quickstart.